**Briefing for Team Leads: Agents, Access and Billing in ClickHouse Cloud**

This briefing covers what a team lead should know about agents in ClickHouse Cloud, a fully managed analytical database listed in the Claude Marketplace as "Powered by Claude".

**Building agents.** No code is needed. A user writes instructions, adds skills and connects tools with MCP (Model Context Protocol). A finished agent can be shared with teammates, and that sharing happens under the user's ClickHouse Cloud permissions.

**Other agents.** MCP appears in a second role as well. ClickHouse has an MCP server, and other AI agents can use it to query the same data. MCP thus connects tools to the agents a team builds in ClickHouse Cloud, and the MCP server gives other agents a route to the data.

**Who bills for Claude usage.** ClickHouse Cloud offers linked billing, currently in beta. It is open to a customer whose Claude Platform organization is billed directly by Anthropic. That customer can link the organization in ClickHouse Cloud, after which Anthropic bills for the Claude usage in ClickHouse Cloud.

**Payment terms under linked billing.** There are two ways to pay, either from an existing Anthropic commitment or on a pay-as-you-go basis. Two limits apply when budgeting. Some credits can't be used, and any subscription charged by ClickHouse Cloud is billed separately from the Claude usage.